**Order of `messages` when returning an edit result (Python SDK)**

`messages` keeps conversation order in the request that reports a Claude API text editor edit: earlier turns, Claude's `assistant` turn, then the `user` turn with the `tool_result`. The `tools` definition is passed again.

```python
response = client.messages.create(
    model="claude-opus-5-6",
    max_tokens=1024,
    tools=[{"type": "text_editor_20250728", "name": "str_replace_based_edit_tool"}],
    messages=[
        # Previous messages...
        {"role": "assistant", "content": [
            {"type": "text", "text": "I found the syntax error in your primes.py file. In the `get_primes` function, there is a missing colon (:) at the end of the for loop line. Let me fix that for you."},
            {"type": "tool_use", "id": "toolu_01PqRsTuVwXyZAbCdEfGh",
             "name": "str_replace_based_edit_tool",
             "input": {"command": "str_replace", "path": "primes.py",
                       "old_str": "    for num in range(2, limit + 1)",
                       "new_str": "    for num in range(2, limit + 1):"}},
        ]},
        {"role": "user", "content": [
            {"type": "tool_result", "tool_use_id": "toolu_01PqRsTuVwXyZAbCdEfGh",
             "content": "Successfully replaced text at exactly one location."},
        ]},
    ],
)
```

The `assistant` turn includes both its `text` and `tool_use` blocks.